**My eval harness tracks tokens and cost. I've assumed its savings percentage is what we'll see on the Claude API bill. Safe?**

The two can differ, because a harness may count cache reads and writes differently from how the Claude API bills them. In one measured migration, both arms (the winning configuration and the old-model baseline) were costed from the harness's own token ledger, giving a -43% saving. Re-pricing both arms the way the API bills cached tokens, using exact token counts from the cache breakpoints, made the reductions a few points smaller: about -40% on the baseline comparison. The comparison is like-for-like either way, as long as both arms use the same basis. State which basis your number uses.